Seeing how an avatar holds or wears a product before paying for a 12s video costs roughly 12-48 additional credits, according to the QuickDesign skill in anthropics/claude-plugins-community. That money buys a single still image combining avatar and product, which then goes to Seedance reference-to-video (R2V) as one `@Image1` reference; the skill also credits this with lower drift mid-render. Its name for this approach to product UGC (user-generated-content style) video is the banana edit pre-stage, after the Nano Banana image edit that produces the composition.